Machines that can't make outbound git connections can still use Claude Code plugins. Give them a seed (a plugins directory filled at build time and loaded without cloning) together with marketplace sources of type `directory` or `file` that live on a shared mount. One environment variable completes the setup, and a side effect is that plugins stop auto-updating:

```bash
CLAUDE_CODE_DISABLE_NONESSENTIAL_TRAFFIC=1
```